**Changing one field of a CMEK config without resending the rest**

An organization that wants to adjust a single setting on an existing CMEK external key config does not have to resend the whole record through the Claude API. Fields missing from the request body stay untouched, because the operation is a partial update. The method is POST, the config's ID goes in the path, and the endpoint is called Update External Key. Some fields are locked in certain cases: `geo` and `provider_config`, for instance, are frozen once a workspace references the config.

```
POST /v1/organizations/external_keys/{external_key_id}
```